**Decision Guide: Choosing a Measurement in the Claude Cookbook's Cost Optimization Notebook**

The Claude Cookbook guide "Cost Optimization on the Claude API" measures an agent at several levels, in Python with Anthropic's SDK. The right tool depends on the question being asked.

**"How many tokens does my agent carry before anyone talks to it?"**
Use `count_tokens`. The guide applies it to the agent's fixed prefix, meaning the system prompt and tool schema, to show their weight before a user turn is added.

**"How does context change as a conversation runs?"**
Use the notebook's `context_bar(label, seen, prev=None, cache_w=None, cache_r=None, *, full=180_000, width=44)`. It prints a solid bar for the tokens that the model saw on one turn. Supply `prev` to see the change from the previous turn, and supply `cache_w` and `cache_r` to split the turn into cache writes and cache reads. These sample values are invented:

```python
context_header()
context_bar("turn 1", 15_000, cache_w=14_000, cache_r=0)
context_bar("turn 2", 18_000, prev=15_000, cache_w=3_000, cache_r=14_000)
```

The second line ends with `18,000 (+3,000)`.

**"Is the cheaper configuration still good enough?"**
Use `results_table(rows, *, numbered=False, ref="baseline")`. It builds an HTML table with one row per configuration and these columns: config, trials (pass/n), mean pass, requests, $ / task, $ / 10k tasks and "vs baseline". Setting `numbered=True` adds a `#` column at the front, and `ref` changes the name in the last heading.

Of these three, only `results_table()` reports quality. Both `context_bar()` and `results_table()` are helpers defined in the notebook itself, so another project must copy or rewrite them.